# Troubleshooting: cache writes spike in a Claude API agent loop with thinking enabled

**Symptom.** The usage field `cache_creation_input_tokens`, which counts tokens written to the prompt cache, jumps on some turns even though tools and system prompt are unchanged. Thinking blocks, the model's reasoning carried in earlier assistant turns, are worth checking in three ways.

**Cause 1: the model strips earlier thinking.** Look at whether the spikes fall on turns where a plain user message follows tool use. On Opus models before 4.5, Sonnet models before 4.6, and Haiku models through Haiku 4.5, a regular (non-tool-result) user message with thinking enabled removes previously cached thinking blocks from context. All messages after the first removed block drop out of cache.

This cause is ruled out on Claude Fable 5, 5.1 and 5.2, Claude Mythos 5, 5.1 and 5.2, Mythos Preview, Opus 4.5 and later (Claude Opus 5.6 included), Sonnet 4.6 and later, and Claude Haiku 5.5. Those models keep previous-turn thinking by default, so the same request leaves the messages cache valid.

**Cause 2: settings vary between requests.** On all models, toggling thinking on or off invalidates the messages cache, and changing `output_config.effort` has the same effect. Compare consecutive requests for these differences. A request that states the model's default effort and one that omits effort are equivalent, so that difference is harmless.

**Cause 3: the API dropped a block.** A thinking block can be dropped when it is replayed to a model that cannot read it, or through a history-editing-check `drop_block`. The messages cache changes from the dropped block's position onward, while the tools and system caches survive. No workaround avoids that loss. Blocks that the receiving model can read, sent back unchanged, leave the cache intact.